A pre-med student memorizes organic chemistry terms on Monday and has forgotten them by Friday. When he gets practice problems wrong, he often cannot tell why.

StudyFetch's study tools, powered by Claude, cover both troubles, according to Anthropic's case study on the company. For forgetting, the platform generates spaced-repetition flashcards, cards meant to be reviewed at intervals over time, which the case study says are for optimal retention. For unexplained mistakes, it creates practice questions that come with detailed explanations. It also provides real-time feedback on student responses, so a learner hears about an answer as he gives it. These three tools form one of the groups of features the case study lists for StudyFetch, alongside content processing and interactive learning.